While reviewing the prompts in her team's recruiting app, an engineer named Lucía notices that nearly all of them end in a question mark. One reads, "What might be worth asking a warehouse supervisor candidate?" The app calls the Claude API and needs a usable list of interview questions each time.

The principle that applies is directness, which Anthropic's "Building with the Claude API" course describes as a matter of how a request is structured. Being "direct" with Claude has two rules: use instructions rather than questions, and start with a direct action verb such as "Write," "Create," or "Generate." Lucía goes through the prompts and converts each question into an instruction that begins with a verb. The example above becomes "Generate eight interview questions for a warehouse supervisor candidate."